**I'm new to this plugin and a bit wary. Does the Claude for Financial Advisors prep doc actually tell me to rebalance, harvest losses or do a Roth conversion?**

No. The pre-meeting template reports data for these three items and attaches a label to each. The rebalance line shows drift against the reference (the IPS, assigned model or stated tolerance named in the document's Data Note), per the portfolio platform, and is marked "for discussion". The tax-loss harvesting line lists positions with unrealized losses that the portfolio platform or custodian returned, also "for discussion". The Roth conversion line states what the data shows, for example an income change noted in the CRM, and is marked "worth modelling". Under the plugin's design, the advisor exercises judgment and makes the recommendation.